**The same `toolu_` identifier, out and back**

Claude's `str_replace` request arrives in a `tool_use` block whose `id` is, for example, `toolu_01PqRsTuVwXyZAbCdEfGh`. After writing the change, the application sends that identifier back with a short success sentence, under the `user` role:

```json
{"role": "user", "content": [{"type": "tool_result", "tool_use_id": "toolu_01PqRsTuVwXyZAbCdEfGh", "content": "Successfully replaced text at exactly one location."}]}
```

Repeating the identifier shows which request the confirmation answers. In the Claude API text editor tool workflow, the block is a `tool_result` and the field holding the repeated value is `tool_use_id`.